Reorganizing a memory store in light of past sessions is a task the Claude API can run as an asynchronous job. The job takes in the memory store together with those earlier sessions, and its product is a reorganized version of the same store. Anthropic calls such a job a dream, and API responses describe it with the `BetaDream` object. The Dreams API that offers it is a research preview whose request and response shapes are volatile.